A user who has just installed the Better Stack plugin from the Claude marketplace, or who asks for it to be set up, is in a situation that one of the plugin's skills was written for. The task at that point is connecting the Better Stack MCP server and confirming that it functions. The skill that carries this out is called `connect-betterstack`.